**Two workloads compared: when a cold Claude API prompt cache matters**

A prompt cache on the Claude API lasts for a set duration, called its TTL. After a quiet spell, the first request may find nothing to read and has to process its prefix again. Three measures address that gap: pre-warming (filling the cache before real traffic arrives), a longer TTL, and keep-alives that hold the cache through the idle period. Each of the three is billed.

| | Tutoring app | Nightly report job |
|---|---|---|
| First request after idle time | A student's opening question | A scheduled task |
| Is anyone watching the wait? | Yes | No |
| Cached part of the prompt | A long course text | A few lines of instructions |
| Case for pre-warming | Worth testing | None for latency |

The tutoring app is a candidate because a person sits through the first request after a lull, which is the only situation where pre-warming earns its place as a latency measure. Its long cached text helps too, since the time that caching saves grows with the cached part of the prompt. The team should write the cost of each of the three options next to the seconds it saves and then choose.

The report job fails on both counts. Nobody sees its first request, and its prompt is short enough that the time saved by caching may be unmeasurable, even if the cost saving is large. If timings confirm that, caching there is kept or dropped on cost alone.